A team wants to hold back tonight's automatic run, let the session that began this morning finish, and still launch a run by hand. All three are compatible in Claude Managed Agents (beta). Only future scheduled triggers get suppressed, in-progress sessions from prior deployment runs carry on, and manual calls to the `run` endpoint are accepted as before. The operation with this behavior is pause, called in the Python SDK as `client.beta.deployments.pause(deployment.id)` on the scheduled deployment, the resource that runs an agent on a cron schedule.